To survive deploys, the developer of a funeral home's obituary-drafting assistant kept a private table of pending tool calls, and after crashes it disagreed with the session. For Claude Managed Agents (beta), the Python reference custom tool loop takes another route: it keeps each call's state from the session's own events. That is what allows it to reconnect after a dropped stream or to restart after the process stops.

Its `track` function begins by skipping events already handled and ignoring confirmations that are merely queued, since the server can still drop those:

```python
if event.id in seen:
    return
if event.processed_at:
    seen.add(event.id)
elif event.type == "user.tool_confirmation":
    return
```

On start, the loop reads the session history. One warning applies: a tool that was running when the process died runs again, so tools must be safe to repeat. The loop needs Python 3.11+ and `anthropic` 2.19.0+.